**`user.tool_result` and `agent.tool_result` on Amazon Bedrock**

`user.tool_result` and `agent.tool_result` are two event types that can each carry the result of a built-in tool call in a Managed Agents session on Amazon Bedrock (beta API). This holds both when listing events with `GET /anthropic/v1/sessions/{session_id}/events` and when streaming them with `GET /anthropic/v1/sessions/{session_id}/events/stream`. Because either type can appear, a client should handle both.